**Q: My understanding is that long context pricing depends purely on what I put in the prompt, and Claude's own words don't count. True for resumed turns?**

Not true there. With Resumable Messages, a beta feature, a paused turn continues through a resuming request, and the earlier output that the model sees on that request is billed as input. The prompt grows by what was already generated, and on some models that growth can trigger long context pricing.

The condition matters: this happens on some models, so it isn't a rule for every supported one. If your turns produce a lot of output across several requests, allow for it in cost estimates. When your code resumes every pause, add up `usage` and stop at your own limit for the turn.